**Sign Out User and `503` responses**

The Claude API's Sign Out User endpoint, `POST /v1/organizations/users/{user_id}/sign_out`, can return `503`. The way to handle it is to send the request again so that the sign-out finishes. Anything the earlier attempt already ended stays ended. The repeated request needs the same beta header, `anthropic-beta: admin-user-sign-out-2026-10-08`, because the endpoint is in beta for Claude Enterprise organizations.